**I want invalid thinking to fail loudly no matter which Claude model a request goes to. What do I send?**

Send two things on every request. One is the beta header `anthropic-beta: thinking-binding-controls-2026-08-01`. The other is this setting in the body:

```json
{
  "thinking": {
    "type": "adaptive",
    "block_binding": {
      "prefix_mismatch_behavior": "error"
    }
  }
}
```

With both in place, a thinking block that fails the prefix check (something before it changed after Claude wrote it) produces a 400 error on every model, whether that's `claude-opus-5-6` or `claude-haiku-5-5`. Omit the header and the model might accept failing blocks without any error, so a test run that passes without the header tells you nothing about your code.